Getting a seat back on a Claude Enterprise plan with a finite pool of purchased seats does not always mean removing a member. Removal does return a seat, but so does withdrawing an invite through the Admin API, and so does letting one expire. The reason is that a seat is consumed before acceptance, by any invite whose status is `pending`.